**Choosing a first project: one dashboard**

An organization with six programs and a year of quarterly statistics does not need six dashboards on day one. The better starting point is to pick the program or campaign that matters most and ask Claude for one dashboard covering it. Other programs and deeper analysis come later. Beginning with a single dashboard and growing from there, instead of tackling every program together, is what building visualization capacity incrementally means when working with Claude on program data.